**Deciding in Bash when a Claude Code status line should rerun git**

Before calling git, a caching Bash script for the Claude Code status line (the script-driven bar at the bottom of the interface) asks whether its stored data can still be used. The test `[ ! -f "$CACHE_FILE" ]` catches a missing cache file. A second test subtracts the file's modification time from `$(date +%s)` and checks with `-gt` whether the result exceeds `$CACHE_MAX_AGE`. Either condition is enough to trigger a refresh. The script wraps both tests in a function named `cache_is_stale()` and guards its git commands with `if cache_is_stale; then`.